The city name "San Francisco" is split across three events when `claude-opus-5` streams an example weather tool call through the Claude Messages API, and the very first fragment of the call is empty. Only concatenation, in order and per block `index`, produces the complete `{"location": "San Francisco, CA"}`. The pieces to collect are the `partial_json` values of `input_json_delta` deltas, such as these consecutive ones:

```sse
event: content_block_delta
data: {"type":"content_block_delta","index":1,"delta":{"type":"input_json_delta","partial_json":" Francisc"}}

event: content_block_delta
data: {"type":"content_block_delta","index":1,"delta":{"type":"input_json_delta","partial_json":"o,"}}
```